# How to create a Managed Agents session and start it in one call (Python)

In Claude Managed Agents (beta), a session is an agent instance running in an environment. Starting one normally takes two requests: one creates the session, and another sends a user event that begins the work. The `initial_events` parameter folds both into the create call. Its name is `initialEvents` in Java and PHP and `InitialEvents` in C# and Go.

**Step 1. Choose the events.** The field is an optional array. It holds at most 50 events, which are processed in order, and only two types are allowed: `user.message` and `user.define_outcome`.

**Step 2. Pass them at creation.** This Python call assumes an SDK `client` and an existing `agent` and `environment`.

```python
seeded_session = client.beta.sessions.create(
    agent=agent.id,
    environment_id=environment.id,
    initial_events=[
        {
            "type": "user.message",
            "content": [
                {"type": "text", "text": "List the files in the working directory."}
            ],
        },
    ],
)
```

**Step 3. Skip the follow-up request.** With at least one event in the list, the agent loop starts as part of this call and the session is created directly in the `running` status. An empty list behaves as if the field were left out, so in that case you still need to send a user event.

**Step 4. Read the seeded message back.** The create response does not repeat `initial_events`. List the session's events instead:

```python
for event in client.beta.sessions.events.list(seeded_session.id):
    if event.type == "user.message":
        for block in event.content:
            if block.type == "text":
                print(f"Seeded event: {block.text}")
```

On Amazon Bedrock, most standard session samples need changes before use.